**Spend figures arrive as strings**

Values such as `"50000"` and `"12050.5"` appear in quotation marks in the example response for listing spend limit increase requests on the Claude API, so code has to parse them before doing arithmetic. The first is `amount` and the second is `period_to_date_spend`. Beside them sit `currency` (shown as `"USD"`), `period`, `actor`, `auto_raise`, `scope`, `source` and `spend_limit_id`. Together these nine fields form the `spend_summary` object in that example from the beta organization endpoint `GET /v1/organizations/spend_limit_increase_requests`.